**A folder name with a year in parentheses**

Marta maintains spreadsheet-export scripts for a small accounting office, and they live in a folder called `Finance (2024)`. Claude Code asks her to approve edit after edit there. She has considered renaming the folder, because she assumes the parentheses would break any pattern she writes.

An `Edit` allow rule, a permission rule that pre-approves file changes, solves this without a rename. Claude Code reads the paths in `Read` and `Edit` rules as gitignore patterns, and parentheses match as spelled:

```text
Edit(./Finance (2024)/**)
```

The `./` makes the path relative to the current directory, and `**` matches across directories.

If her prompts continue after she adds a rule, the path's syntax is worth checking. An allow rule whose path isn't usable as a gitignore pattern doesn't approve anything.